# Design note: why MCP Sampling uses preferences instead of model names

In Model Context Protocol (MCP) Sampling, the server wants a completion but the client owns access to the models. (Sampling is deprecated as of protocol version `2026-07-28`, and new implementations SHOULD NOT adopt it.) The two sides may use different AI providers with different offerings, so a server cannot simply demand a model by name. The client may have no access to that exact model, or may prefer another provider's equivalent.

The protocol's answer is a preference system with two parts: abstract capability priorities and optional model hints.

**Priorities** describe needs without naming anything. Each is normalized to the range 0 to 1:

| Field | A higher value prefers |
|---|---|
| `costPriority` | cheaper models |
| `speedPriority` | faster, lower-latency models |
| `intelligencePriority` | more capable models |

**Hints** let the server suggest particular models or model families. Each hint is treated as a substring, which allows flexible matching against model names. Several hints are evaluated in order of preference, so the first is the favorite and later ones act as fallbacks.

Both parts appear together here:

```json
{
  "hints": [
    { "name": "claude-3-sonnet" },
    { "name": "claude" }
  ],
  "costPriority": 0.3,
  "speedPriority": 0.8,
  "intelligencePriority": 0.5
}
```

This object asks first for a Sonnet-class model and then for any Claude model. Speed at 0.8 is very important, cost at 0.3 matters less, and 0.5 expresses moderate capability needs.

None of this transfers control to the server. Hints are advisory, and the client makes the final selection from the options it has available.